Which content type will the Claude API receive for an uploaded file? In the Anthropic TypeScript SDK, a `File` or `fetch` `Response` passed as is keeps the type it already has. Typeless data, a stream for instance, is sent as `application/octet-stream`. When you want to pick the label yourself, the setting is `type`, available in both `toFile()` and `new File()`:

```typescript
await client.files.upload({
  file: await toFile(fs.createReadStream("/path/to/file"), undefined, {
    type: "application/json"
  })
});
```